Passing the server its own credential is the required setup when a self-hosted Claude Managed Agents deployment runs on Docker Compose and keeps Files API contents in a bucket. The Files API, which is in preview on self-hosted servers, holds uploads and agent outputs in a file store, and a bucket is one kind of store. With a separate credential, the server reaches that bucket without relying on the host's cloud role. The role is avoided because code in a session could take it and use it to reach every file.